**Questions and Answers: Zoom Web SDK Video That Looks Lower Than HD**

These answers draw on the HD Video Resolution guide in the Zoom plugin, a partner-built Claude plugin for Zoom integrations.

**Is a low-resolution tile always a fault?**
No. The guide itself recommends modest qualities for most tiles. In Speaker View only the active speaker gets 720p or 1080p, while other participants get 180p. Everyone in a 3×3 gallery is recommended at 360p, and everyone in a 5×5 gallery or in small thumbnails at 180p.

**How can an app tell whether the device handles HD?**
In the Zoom Video SDK, `getVideoCapabilities` returns an object with `maxResolution` and `hdSupported`:

```javascript
const capabilities = await stream.getVideoCapabilities();
console.log('Max resolution:', capabilities.maxResolution);
console.log('HD supported:', capabilities.hdSupported);
```

**What must the server send?**
SharedArrayBuffer (SAB), the browser feature needed for sending 720p video, depends on Cross-Origin Isolation headers from the server:

```
Cross-Origin-Opener-Policy: same-origin
Cross-Origin-Embedder-Policy: require-corp
```

An Express.js app sets them in middleware, with `res.setHeader('Cross-Origin-Opener-Policy', 'same-origin')` and `res.setHeader('Cross-Origin-Embedder-Policy', 'require-corp')` followed by `next()`. An Nginx configuration uses `add_header Cross-Origin-Opener-Policy same-origin;` and `add_header Cross-Origin-Embedder-Policy require-corp;`.

**Which browsers support SAB?**

| Browser | Minimum version |
|---|---|
| Chrome | 68+ |
| Edge | 79+ |
| Firefox | 79+ |
| Safari | 15.2+ (macOS), iOS 15.2+ |
| Opera | 73+ |

The guide notes that Safari requires newer versions and may have limitations.